The **API credits** section on claude.ai is where Claude Max, Ultra, and Team subscribers claim their included Claude API credits. It is under **Settings > Billing** on Max or Ultra and under **Organization settings > Billing** on Team. There the subscriber selects the Claude Console organization that should receive the credits, and linking it accepts the program terms. Ineligible subscribers don't see API credits in settings, and anyone who expects to be eligible can contact support.